To see subagent text stream live in Claude Managed Agents, the feature to use is per-thread `event_deltas`. The anthropics/claude-cookbooks repository shows it on a curriculum-planning team whose structure builds on the shapes of `CMA_coordinate_specialist_team.ipynb`. That same example treats a model `effort` set per agent as a lever on cost, passes `initial_events` when the session is created, and calls `agents.update` in its versionless form. Its notebook is `CMA_watch_subagents_live.ipynb`.